**Reviewing a client that sends a server tool's header only once**

During code review, look for a client that attaches a server tool's beta header to the request defining the tool mid-conversation and drops it afterward. That pattern breaks a Claude Messages API rule: the header must be present on all subsequent requests in the conversation. The rule applies only to server tools that need a beta header of their own. Dated tool types retain those requirements, and the header enabling by-value definitions, `inline-tools-2026-09-15`, is a separate beta that doesn't cover them.